A retail analytics team has an agent running on the Claude API that reaches outside tools through server addresses. Now the company wants the same agent on Amazon Bedrock, and an engineer plans to copy the configuration over unchanged.

That plan misses two differences. On the Claude API, the MCP connector in Claude Managed Agents (beta) declares each Model Context Protocol (MCP) server by name and URL, and the MCP toolset defaults to the permission policy `always_ask`, which requires user approval before each tool call.

On Amazon Bedrock, where Claude Managed Agents is also in beta, AgentCore Gateways replace MCP server URLs. The default permission policy differs there as well, so the engineer shouldn't assume the same approval behavior. The right starting point is the Claude Managed Agents for Amazon Bedrock guide, read before moving the agent.